**Can plugin settings have defaults, limits or a dropdown?**

*I'd like one setting to be mandatory, one to fall back to a default, and one to be chosen from a list. Does Claude Code's `userConfig` stretch that far?*

It does, through optional fields on each option in `plugin.json`:

- `required`: when `true`, the configuration dialog refuses an empty value.
- `default`: used if the user supplies nothing; a string, number, boolean or array of strings.
- `multiple`: lets a `string` option hold an array of strings.
- `min` / `max`: bound a `number`.
- `options`: the accepted values for a `string`, presented as a picker in `/config`.

`options` needs Claude Code v2.1.271 or later, and users on earlier versions can't load a plugin that declares it. It also doesn't apply to `multiple` or `sensitive` fields.